A consultant's plugin sets a proxy variable, and in a Cowork cloud session the write is turned down. She asks why.

In a Claude Code session that asks its organization for its settings, a Cowork cloud session, this holds with or without the sec-default mod seated. A plugin, built in or not, sets or unsets only a variable that the filters on every settings `env` would let a person's own settings file set there. Any other write, the proxy and certificate variables among them, is held and answered `{ deny }`. A plugin the container's managed settings enable is held alike, since the session may be able to write that file. Also held is a write or unset of a name a higher settings tier sets there: the project's, the local, a `--settings` file's or the organization's own settings `env`.